Two cutoff dates are published for Claude Fable 5, and they coincide: the reliable knowledge cutoff is January 2026 and the training data cutoff is January 2026 as well. "Reliable knowledge cutoff" means the date through which a model's knowledge is most extensive and reliable. Neither value should be mixed up with the release date of Claude Fable 5, which was June 9, 2026. The model is a legacy offering on Claude Platform with the Claude API ID `claude-fable-5`.